**What a session receives from its deployment**

Sessions created from a Claude Managed Agents deployment get events right after creation, attached resources and stored credentials supplied by vaults. The Anthropic Terraform provider shows these on each item of `anthropic_beta_deployments` as `initial_events`, `resources` and `vault_ids` respectively. Write-only credentials are omitted from `resources`, which otherwise repeats the input. The deployment itself can also carry a map of arbitrary strings, limited to 16 key-value pairs, exposed as `metadata`.

```hcl
data "anthropic_beta_deployments" "all" {}

output "metadata" {
  value = data.anthropic_beta_deployments.all.items[*].metadata
}
```